A university systems administrator is moving the configuration service for Claude Desktop to a new hostname. Her shortcut was to have the old service include the new address in the JSON it sends back, yet every lab machine keeps calling the old host.

That service is a bootstrap server, an HTTPS endpoint that returns each user's configuration, and it cannot redirect devices this way. The keys `bootstrapEnabled`, `bootstrapUrl`, `bootstrapOidc` and `bootstrapHeaders` are MDM only. They can be set only in an MDM (device management) profile or the local configuration file, and Claude Desktop ignores them in a bootstrap server's response.

To move the machines, she changes `bootstrapUrl` in the MDM profile, or in the local configuration file on machines without MDM. Changes to the other three keys belong in the same places.